Latoya is a second-year biology student with a light week between exams. She has used chatbots now and then, but she wants something structured that she can finish in an afternoon, covering both her coursework and the internship hunt coming next term.

AI Fluency for students, a course on Claude Academy, matches that gap. It helps students build skill in working with AI for three purposes: learning, career planning, and academic success, all through responsible collaboration with AI. Claude Academy lists the course at 3 hours with 1 quiz, so Latoya can set aside a single afternoon for it. She opens the course on Claude Academy, works through the lessons, and takes the quiz. The material speaks to her situation as a student, including both her studies and her first steps toward work.